The trial of a menu-costing assistant at a catering company has ended. Before tearing it down, the developer asks which pieces vanish outright, since he remembers that agents are archived.

For most Claude Managed Agents resources, `terraform destroy` with the Anthropic Terraform provider deletes the object:

| Resource | What destroy does |
| --- | --- |
| `anthropic_beta_environment` | Deletes the environment |
| `anthropic_beta_vault` | Deletes the vault |
| `anthropic_beta_vault_credential` | Deletes the credential |
| `anthropic_beta_memory` | Deletes the document |
| `anthropic_beta_memory_store` | Deletes the store, unless it's archived |
| `anthropic_skill` | Deletes the skill and all of its versions |

The skill deserves a second look, because its earlier versions go with it. Agents and deployments differ from this list, as destroy archives them permanently. The `beta_` types call beta APIs. Some resources have deletion protection, on by default, and while it's on the destroy stops with an error.